**Lesson: two names for every email setting in self-hosted Claude Managed Agents**

Every email setting of a self-hosted Claude Managed Agents server is known by a dotted name and by a matching environment variable. `mail.host` pairs with `CMA_MAIL__HOST`, `mail.username` with `CMA_MAIL__USERNAME`, and `console.url` with `CMA_CONSOLE__URL`. In each variable, two underscores stand where the dot was.

Having a variable for each setting doesn't make the environment the right home for all of them. On Docker Compose and on Kubernetes, every setting except the password goes in the settings file. The password runs the opposite way: `mail.password` is labeled environment only, so it is supplied as `CMA_MAIL__PASSWORD` and never written in that file.

The credentials that the server uses to sign in to the SMTP server are therefore split across two places. On Docker Compose, the name sits in the settings file:

```yaml
mail:
  host: smtp.example.com
  from: cma-server@example.com
  recipients:
    - alerts@example.com
  username: mailer
```

Its password sits in `.env`, in single quotes:

```text
CMA_MAIL__PASSWORD='your-password'
```

Neither credential has a default, and the two must be set together or both left out. An edit to one place should prompt a look at the other.

The password is special in a second way. At startup, any `mail` setting makes the server demand `mail.host`, `mail.from` and `mail.recipients`, with the password as the only exception. A lone `username` in the file stops the server from starting under that rule, while a lone `CMA_MAIL__PASSWORD` doesn't trigger it. The exemption covers that rule only. With a password and no username, the server can't send email, and in some cases it also doesn't start.